**We ran a privacy review on our feature and got a list of risks. Will the pia-generation skill also work out how to fix them for us, or is that on our developers?**

Designing the fix falls to your engineers. The pia-generation skill, which belongs to the privacy-legal plugin in Anthropic's claude-for-legal repository, drafts Privacy Impact Assessments (PIAs) but does not design mitigations, the controls that reduce a risk. In its own words: "It describes what needs mitigating; engineering designs the fix." What the skill hands to the product team is a conditions list with owners and deadlines. Its example of a good condition is "add audit logging to the admin panel's location lookup, owner: [eng lead], before launch," as opposed to a vague "improve security." The condition names the need, the owner and the timing, and engineering designs the solution.